A claims trainer at a small insurer was browsing Anthropic's GitHub repository anthropics/claude-cookbooks and came across a detailed auto claims manual. It had exclusion codes, a 60-day appeal window and a fraud scoring table, and she wondered whether she could lift those rules into her onboarding slides.

She should not treat them as real insurance policy. The file, `cost_optimization/assets/policy_manual.md`, is sample data kept as an asset in the `cost_optimization` folder of the Claude Cookbooks. It is a made-up internal auto claims adjudication manual for a fictional company called Acme Insurance. The header carries a document ID, CLM-ADJ-2024.3, and the label "Internal Use Only", but these belong to the fiction. Every rule, code, deadline and threshold in it is illustrative content written for the cookbook, so her slides need the actual procedures of her own company and jurisdiction instead.